# Code review: failure handling around an unattended Agent SDK run

**Change under review.** A colleague adapted the Claude Cookbook's scheduled repository reviewer (Claude Agent SDK, Python) and called the recipe's `run_review` helper with no error handling, then read the findings straight from the outcome.

**Comment 1: catch the terminal error.** When a run ends with a terminal error result, the Agent SDK raises it as a `ResultError`. The recipe logs the subtype, the terminal reason and the cost before re-raising:

```python
except ResultError as exc:
    cost = (exc.data or {}).get("total_cost_usd")
    cost_str = f"{cost:.4f}" if isinstance(cost, (int, float)) else "n/a"
    print(
        f"REVIEW-CYCLE-INCOMPLETE stage=run-2 subtype={exc.subtype} "
        f"reason={exc.terminal_reason} cost_usd={cost_str}"
    )
    raise
```

Keep the `isinstance` test, which prints "n/a" whenever the cost is not a number.

**Comment 2: a run that returns can still be incomplete.** The recipe checks three more conditions on the returned outcome, here named `second`: a subtype other than "success", a `session_id` of None, and an empty structured payload. Any one of them prints the incomplete marker and raises a `RuntimeError`:

```python
if second.subtype != "success" or second.session_id is None or not second.payload:
    print(f"REVIEW-CYCLE-INCOMPLETE stage=run-2 subtype={second.subtype}")
    raise RuntimeError("run 2 did not complete")
```

**Comment 3: exercise the path on purpose.** Run a fresh full review with `max_turns=1`, a cap that one full review cannot fit. The SDK raises `ResultError`, and the recipe's recorded output was:

```
REVIEW-CYCLE-INCOMPLETE stage=induced subtype=error_max_turns reason=max_turns cost_usd=0.0032
```

No completion line follows it. The `cost_usd` value is above zero because a failed run still consumes cost.